**Casebook: four errors recorded in the math-olympiad verifier patterns**

The file verifier_patterns.md, part of the math-olympiad plugin in anthropics/claude-plugins-official, pairs each of its checks with an error that the check catches. Four of those errors follow, with the diagnosis that the file gives.

**Case A: a borrowed formula (Pattern 23, "Formula's scope never stated").** A proof applies "κ₄ = 3d − 1" to an m-piece Cantor set. The identity had been derived for 2-piece Cantor sets. With m pieces, additive energy enters the real formula, which can differ by a constant factor.

**Case B: a misplaced diagonalizer (Pattern 35, "Count quantifiers before diagonalizing").** An argument sets out to "Find an x not computed by any small circuit". Confirming that no small circuit computes x requires a ∀ ("for all") over circuits, so the diagonalizer belongs to Σ₂, not NP. According to the file, this explains why Kannan gives Σ₂ᴾ ⊄ SIZE and not NP ⊄ SIZE.

**Case C: strength claimed backwards (Pattern 58, "Quantifier direction on domain size").** An author shrinks a domain D and misjudges the effect. For "∀ S ∈ D, φ(S)", a smaller D means fewer obligations and a weaker statement. For "∃ S ∈ D, φ(S)", a smaller D means fewer candidate witnesses and a stronger statement. The error consists of exchanging the two.

**Case D: the wrong problem solved (Pattern 60, "Easiest-interpretation trap").** The file counts 63 solutions as "technically correct" and only 13 as "meaningfully correct". Its explanation for the difference is that solvers answered the easiest grammatically valid reading rather than the intended one.